**`/mcp-server-dev:build-mcp-server`**

This command is the build skill of the official `mcp-server-dev` plugin for Claude Code. It is run at the Claude Code prompt once the plugin has been installed:

```
/mcp-server-dev:build-mcp-server
```

Claude responds by asking about your use case. It then scaffolds a Model Context Protocol (MCP) server, which is either a remote HTTP server or a local stdio server.